**What `"oversized_image": "error"` returns**

`"oversized_image": "error"`, set inside an image block's `transformations` field, causes the Claude Messages API to reject the request with a 400 `invalid_request_error` whenever that image would be resized. The message names the image's dimensions and the largest dimensions that fit. That reported target is the biggest size, at the image's aspect ratio, accepted by every model named on the request. Rescale the image to it and send the request again.